Self-hosted sandboxes in Claude Managed Agents place four security areas with the customer: hardening, egress, key custody and trust boundaries. The security model for this feature distinguishes what the customer owns from what Anthropic cannot do, and these four items sit on the customer's side. This ownership applies to the self-hosted setup, the one selected with `config:{type:self_hosted}`.